**Why a policy redraft carries a draft filename**

The regulatory-legal plugin in Anthropic's claude-for-legal GitHub repository includes a skill called `/policy-redraft`. It takes a gap, meaning a place where a company policy is out of step with a regulation, and produces a marked-up redraft of the affected policy text as a first draft for internal review. Several of its rules exist to keep that draft apart from the approved policy.

The first safeguard is the name of the output file, which follows this pattern:

```
[policy-name]-proposed-redraft-[YYYY-MM-DD].md
```

Two shorter names are explicitly ruled out: `[policy-name].md` and `[policy-name]-v2.md`. The skill describes the word "proposed-redraft" and the date as load-bearing, because together they prevent anyone from mistaking the draft for the current version of the policy.

Location is the second safeguard. If a matter workspace (a folder that holds the files for one legal matter) is active, Claude is told to write the redraft there. Without an active workspace, the file goes to the current working directory or to a location the user names. The policy library source directory is off limits in every case.

The third safeguard is the limit on what the skill does with its own output. It does not apply the redraft to the original policy document, since that action belongs to the policy owner. It does not close the gap in the gap tracker either, because a gap closes only when the redraft has been both applied and approved. The content of the draft is restrained in the same way: the skill does not rewrite the whole policy, and makes the smallest possible edit that closes the gap.